**Matching a Zoom App's needs to OAuth scopes**

An app that creates or modifies Zoom meetings needs the scope `meeting:write`, and one that reads meeting details uses `meeting:read`. Reading a user's profile corresponds to `user:read`. For in-meeting functionality the scope is `zoomapp:inmeeting`, described as the most common. These four are the entries that the partner-built Zoom plugin for Claude places under the heading "Required Scopes" in its OAuth reference for the Zoom Apps SDK.